**Q: Where was Vambe planning to go next?**

At the time of the Claude Platform case study on Vambe, the Chilean conversational AI startup's immediate focus was Brazil, which the case study calls Latin America's largest market. Beyond that geographic expansion, Vambe was exploring three product directions. One was predictive customer insights. Another was voice interactions for phone-based sales. The third was agentic workflows that coordinate both customer-facing and internal operations. All three were described as areas the company was exploring, not as features it had already released.